**Why malformed input throws in the Anthropic TypeScript SDK's partial JSON parser**

When input is malformed rather than merely cut short, for example because of a mismatched closing bracket or a stray backslash outside a string, the partial JSON parser vendored in `@anthropic-ai/sdk` ends in an exception. The thrower is `JSON.parse`, which receives the text exactly as it was originally given. The function that hands it over is `partialParse`, and the signal that sends it down this path is a `null` return value. That `null` comes from `tokenize` and `unstrip`, under a local change to `parser.ts` in `src/_vendor/partial-json-parser`.